**Who runs the desktop that Claude controls?**

No desktop is waiting on Anthropic's side when Claude requests a click through the Claude API. The machine is yours, and so is the code that performs the click. Screenshots and action requests do pass through Anthropic, where they are handled in real time and are not retained. This division of labor is what it means for computer use, Claude's desktop control tool, to be a client-side tool.